Activity Feed history survives when Anthropic's Compliance API is turned off. The Activity Feed is the stream of organization-wide activity events, readable with the `read:compliance_activities` scope, and events recorded before the switch-off aren't deleted. What changes is recording: new activity isn't written to the feed until the Compliance API is on again. Activity that occurs in between can't be recovered later, so the feed keeps its older events and has a gap for the off period.